**What is the Juniper Square plugin for Claude, and what data does it cover?**

It is a plugin listed on the Claude marketplace at claude.com/marketplace/plugins/juniper-square. The listing describes Juniper Square as "the operating system for the private markets." According to that listing, the plugin lets users both query and act on their Juniper Square data, so it is presented as more than a way to look things up. The areas named are investor contacts, fund offerings, positions, subscriptions and documents, and the listing adds "and more," so those five are not given as the full set. The marketplace page carries an "Add to Claude" button.